When a recurring Claude Code task has to continue after you shut your laptop lid, it needs to run somewhere other than your computer. A `/loop` task is local, so it is the wrong fit. The command to use is `/schedule`, whose jobs execute in the cloud. Check availability first: this capability starts out turned off, and an organization's policy can disable scheduled cloud jobs. Running `/help` shows what your session actually offers.